Nadia symlinked part of her projects folder to another drive. Later Claude Code reported `Refusing to use <path> as an isolation worktree`, adding that the directory's git identity could not be verified. Her instinct is to delete the worktree, the session's separate git working directory, and start over.

Several refusal endings have dedicated recoveries, such as `it contains the protected checkout`. For any other ending, the message states the problem and its fix, for example removing a `core.worktree` redirect or recreating the worktree, and she should follow it.

An identity that could not be verified calls for caution, because the directory may be healthy. Before deleting anything, Nadia deals with the cause named, here a symbolic link in the worktree's path. Git failing to run is another such cause. If she does recreate, she salvages her changes first.